# `allow` rules and skills from MCP servers

An `allow` rule for a skill's name, in the form `Skill(name)`, is the usual way to skip the prompt for a skill in Claude Code. It doesn't work for a skill that comes from an MCP server: the prompt for such a skill can't be skipped with a rule naming the skill. The permission rule has to be set for the skill's MCP server instead.